Tracking changes to single memories in a Claude Managed Agents memory store calls for polling, and the place to poll is the memory-versions endpoints. No webhook POST reaches your endpoint when one memory changes or when a memory version appears, because neither kind of object produces webhook events. A developer who scans the supported `data.type` values for an update event on stores will not find one: the absence of `memory_store.updated` is intentional.